`handleMessage(event)` is the method that receives incoming Zoom events in the `ReconnectingWebSocket` example of the Zoom plugin's WebSocket guide, part of Anthropic's knowledge-work-plugins repository. Each message is parsed with `JSON.parse` before it arrives there. The default version logs the `event.event` and `event.payload` fields, and a comment in the code tells developers to override it.

```javascript
handleMessage(event) {
  // Override this method to handle events
  console.log('Event:', event.event, event.payload);
}
```